An engineer on a build team is browsing Anthropic's On-Call Kit, the GitHub repository `anthropics/oncall-kit`, and opens a file that reads like an outage log. She wonders whether it records a real incident. It does not. The repository keeps fictional incident threads as test fixtures under `test-fixtures/corpus/threads/`, and her file, `INC-2016.md`, is headed:

```
# INC-2016 — 2026-05-30 (FICTIONAL — test fixture)
```

The made-up thread is short and covers one alert from start to finish. At 22:24, alerts-bot reports `mq-stall` firing. Priya Shah picks it up, checks the `mq.depth` panel, searches the coordinator logs with `grep 'lease\|lock' coordinator.log`, and looks in the releases feed for a deploy that touched the coordinator. Her root cause is "coordinator deploy left stale lease; queue frozen." She clears the lease, and at +27m she reports metrics back to baseline and resolves the incident.